**Q: We configured Claude Desktop on 3P through Setup and now want to push only our logo by MDM. Will that small profile wipe our other settings?**

It won't. When `deploymentLogo` (since version 5.11492.0) is alone in an MDM profile, or sits there with app-behavior keys only, settings from other sources stay in force. The profile does have costs, the same ones that apply to a profile carrying the `organizationAnnouncement` key:

- Update all devices before you deploy it.
- A first profile blocks WSL, and the related key to review is `disableWslSessions`.
- Over a Setup configuration like yours, it takes Code's shell offline on macOS and Linux until Setup sets `allowedEgressHosts`.